Showing a reply on screen as it arrives, fragment after fragment with no newline added between them, needs two things in Python: a source of text fragments and a `print` call using `end=""` and `flush=True`. With the Anthropic Python SDK and the Claude Messages API, the source is `stream.text_stream`, available inside a `client.messages.stream()` block:

```python
client = anthropic.Anthropic()

with client.messages.stream(
    model="claude-opus-5-6",
    messages=[{"role": "user", "content": "Hello"}],
    max_tokens=256,
) as stream:
    for text in stream.text_stream:
        print(text, end="", flush=True)
```